**Role restriction in Claude Tag: plan requirement**

Role restriction in Claude Tag, the Claude app for Slack, lets an organization decide who can use Claude according to the roles its members hold. The feature requires an Enterprise plan. Team plans have no role-level control over Claude Tag. On a Team plan, the only restriction on who can use Claude is the **Restrict to your organization** toggle, which limits use to Slack users with a Claude account in the organization and doesn't always require sign-in in Slack Connect channels.